**Q: Only one of our MCP servers is slow. Do I have to raise the timeout for everything? And does that same setting affect shell commands?**

You can change it for one server. In Claude Desktop on 3P (third-party deployments), put `toolTimeoutSec` on that server's entry to set its tool-call timeout. The general key, `mcpToolTimeoutSec` (integer, 60 to 3,600 seconds, version 1.37937.0 and later), is the per-call timeout for MCP tool calls overall.

The general key does reach the shell tool in the Claude tab, but only downward. That tool runs up to 600 seconds, or the `mcpToolTimeoutSec` value if it is lower. A value of 300 caps the shell tool at 300 seconds, while a value of 1,200 leaves it at 600.